**I set `sslmode=verify-full` in the Postgres URL for Claude apps gateway on AWS, figuring the container would trust RDS certificates automatically. Now boot fails on certificate verification. Why?**

The trust isn't automatic. With `sslmode=verify-full` in the connection string, the gateway image has to trust the Amazon RDS certificate authority (CA) bundle. The gateway exits at boot with a Postgres TLS certificate verification error when the bundle wasn't copied into the image, or when the `NODE_EXTRA_CA_CERTS` environment variable doesn't point at it.

Add two lines to the Dockerfile: one that copies the RDS CA bundle into the image, and one that sets `NODE_EXTRA_CA_CERTS` to its location. Then rebuild the image, push it under a new tag, and redeploy.